**Browser sign-in switch off, with in-app Workforce Identity or in-app Entra ID**

**Allow Claude Code to sign in with the browser instead of the Entra broker** applies to connections whose sign-in flow is `broker`, the operating system's Microsoft Entra sign-in component, which Claude Code in the terminal can't use. When such a connection uses in-app Workforce Identity or in-app Entra ID sign-in and the switch is off, Claude Code still uses the organization's connection. Model requests are signed with the developer's own Google Cloud or Azure credentials.